Whether a crypto organization on Tres Finance books gains and losses globally, per asset group, per wallet or per wallet group is put to the user as a question before ERP rules are drafted. The first two choices apply when inventory is tracked per asset (`by_asset` mode) and the last two when it is tracked per wallet (`by_wallet` mode). A companion question settles fees: a single generic account, or a separate account for each chain. Both belong to Step 4c, "Gain/Loss & Fees", of the `tres-erp-rule-suggestions` skill in the TRES Finance plugin for Claude Code.